A plugin-root `SKILL.md` is a skill file placed directly in a Claude Code plugin's top directory, such as `my-plugin/SKILL.md`. It has no skill directory to take a name from, so the frontmatter `name` supplies the whole final segment of the command. This line produces `/my-plugin:review`:

```yaml
name: review
```

If the file has no `name` field, Claude Code falls back to the plugin's directory name for that segment.